`ANTHROPIC_BASE_URL` can name a gateway for a self-hosted Claude Managed Agents server whose `inference.provider` is `anthropic`. Such a gateway might not serve the model list. The server relies on that list to find models newer than its release, so without it, saving an agent that uses a newer model can fail with `model is not supported`. Adding a model entry lets the server use the model without the list.